Choosing between two prompts, two SKILL.md files, two subagent definitions, two settings/MCP configs, two hooks or two `pipeline.md` files is a head-to-head comparison. In the Vouch plugin from the Claude marketplace, such a pair is assessed under a named judging criterion and the result is a verdict declaring the winner. The component responsible is `vouch-judge`.